**Q: Doesn't Anthropic's clinical-trial-protocol skill just assume every trial is randomized and blinded?**

No. In this skill from the anthropics/healthcare repository, protocol Section 6.4, "Measures to Minimize Bias: Randomization and Blinding", has a target of 50 lines, and its content depends on the design of the trial. The instructions are split into three conditional branches. "If Randomized" covers the randomization method and the security of the randomization code. "If Blinded" covers blinding methods and unblinding procedures. "If Open-Label", for a trial run without blinding of treatment, covers the justification for that design and how bias is mitigated. Section 6.4 is written during Step 3, the intervention step that generates Sections 6-7.